Farah, a recruiter, has seen a coworker draft and send Slack messages from a small live panel inside Claude. She searches her settings for a switch that turns this on and finds none.

No such switch is needed. What she saw is an interactive connector, a Claude connector that shows a live app in the conversation, and interactive connectors are on by default once the relevant connector is enabled. Farah goes to the Connectors Directory, looks for connectors marked with the "Interactive" badge, and picks Slack. She connects and authenticates, then starts a conversation and asks Claude for something Slack handles, such as drafting a message to her hiring team. The interactive elements appear automatically when relevant. There is no additional setup, and the interactive connector uses the same permissions she granted when connecting the tool.